A travel-planning startup runs long research jobs on Claude Managed Agents. Its backend has a cron task that asks about every open session every few seconds, and most of those requests come back with nothing new. An earlier attempt kept a server-sent events (SSE) stream open for each job, which tied up connections for the whole run.

Managed Agents webhooks offer a third option. Anthropic sends an HTTP POST to the developer's HTTPS endpoint when a Managed Agents resource changes state, so the backend neither polls nor holds a stream.

To switch over, the team registers an endpoint in the Console under Manage -> Webhooks and subscribes it to event types such as `session.status_idled`. The handler verifies each delivery with the beta SDK method `client.beta.webhooks.unwrap()`, fetches the session named in the event, and returns any 2xx status to acknowledge it.